A property management company links its work-order server to claude.ai from a Linux VM. The developer ran the certificate refresh once, saw it finish cleanly, and assumed the job was handled from then on.

On Docker Compose, a Claude Enterprise MCP tunnel depends on the engineer scheduling that refresh. The `renew-cert` command renews the proxy's 90-day server certificate when 30 days or less remain:

```bash
cd /path/to/mcp-tunnel && docker compose run --rm -T setup renew-cert --output=dir:/data --renew-before=720h
```

He schedules it daily, for example with cron, under a user with access to Docker, and adds an alert for when it fails.

Only one certificate option skips this: **Your own server certificate**, where the deployment has no renewal job and the team renews the certificate itself before expiry. Installs using **Setup token** or **Your own CA** both need the daily schedule.